**Q: When is it most worth adding XML tags to a prompt for Claude?**

Two situations stand out. The first is volume: tags are most useful when the prompt includes large amounts of context or data, such as 20 pages of sales records wrapped in `<sales_records>` tags. The second is variety: tags are particularly valuable in complex prompts that combine instructions, data, examples and other kinds of content. A debugging request that holds both your code and library documentation is a good case, with `<my_code>` around one and `<docs>` around the other. Smaller prompts can still gain clarity from tags, but large or mixed prompts are where they matter most.